A graduate student has started Claude Code in a fresh thesis repository and isn't sure where behavior rules should be saved: with the plugin she installed, or with her project. For the hookify plugin in anthropics/claude-plugins-official, the `/hookify` command marks the answer as important. Rule files must be created in the `.claude/` folder of the current working directory, the one where Claude Code was started, and not in the plugin directory.

Her repository has no such folder yet, and the command covers that case by telling Claude to create it first:

```bash
mkdir -p .claude
```

Claude is then told to write each file with the Write tool, using the relative path `.claude/hookify.{name}.local.md`, which should resolve to the project's `.claude` directory.